A project manager at a telehealth startup is building a rollout plan for Claude and has put every task under the name of the one systems administrator. The administrator points out that some of the steps belong to other people.

Setting up Claude Code for a HIPAA-ready organization on a Claude Enterprise plan splits the work across three roles:

- The Primary Owner of the Claude organization applies the HIPAA configuration itself.
- An IT or security administrator prepares developers' computers, ideally finishing before the configuration is applied.
- An Owner turns on cloud features, such as Claude Code cloud sessions and Remote Control, which the unified HIPAA configuration includes but doesn't switch on.

The plan should assign each step accordingly. If members also use Cowork, it needs the separate setup for Cowork (local mode) too.